A knitting-pattern generator adds a "Close my account" button, and the developer wonders whether the customer's record on Claude Platform can be parked for a month in case the knitter changes their mind. That record is a user profile, the per-customer entry in the Claude API whose ID starts with `uprof_`.

The call for removing it is `DELETE /v1/user_profiles/{id}`. It is meant for two moments: an end customer closes their account, or they ask for their data to be erased. The delete can't be undone, so any grace period has to happen in the app before the request is sent. For a departing knitter, stop sending the ID on their requests first, then delete. If the profile is attached to a workspace, the API refuses the delete with a `400` until that workspace is archived.